**`approve(event)` is your function, not an SDK method**

`approve(event)` stands for decision logic that the developer supplies in a Python client for Claude Managed Agents. Its truth value fills the `result` of the confirmation for a paused tool call:

```python
events=[{
    "type": "user.tool_confirmation",
    "tool_use_id": event.id,
    "result": "allow" if approve(event) else "deny",
}]
```

The function is free to put the question to a person or to evaluate a rule of your own design. With nobody monitoring the run, it should return a false value so that the call is denied.